A chief operating officer at an asset manager has a planning meeting next week and needs a short list of places where AI agents could help the risk function. He does not want to guess at which tasks are realistic.

Anthropic's guide "The AI investment firm" offers such a list in its chapter on risk management in the middle office. It names four main use cases. The first is drafting daily risk commentary. The second is investigating limit breaches, meaning cases where positions cross or come close to a risk limit. The third is designing and testing new stress scenarios. The fourth pairs two tasks: validating models and monitoring counterparties, such as prime brokers, exchanges and custodians. He can put those four headings on the agenda and ask the risk team which of them matches its own workload.